**`CLAUDE_CODE_DISABLE_INLINE_SHELL_RM_PROMPT`**

`CLAUDE_CODE_DISABLE_INLINE_SHELL_RM_PROMPT`, set to `1`, stops Claude Code from reading scripts passed to a shell with `-c`, such as `bash -c 'rm -rf ~'`, for critical-path removals. Claude Code still checks the shell variable and positional parameter targets in those scripts, and the other critical-path checks keep running. This environment variable requires v2.1.288 or later. Set it in the environment that launches Claude Code, since a copy delivered through a settings `env` block is ignored.

```bash
export CLAUDE_CODE_DISABLE_INLINE_SHELL_RM_PROMPT="1"
claude
```